Ahead of a switch to Google Cloud billing, the developer of a real-estate listing writer sketches an adapter layer in Python. It would translate each existing Claude call into whatever method names the Google-facing client turns out to use.

No translation is needed on Claude Models on Google Cloud (Anthropic managed), the Anthropic-operated Claude API reached through a Google Cloud project. Construction is different, but afterward the beta client is called just like the standard `Anthropic()` client:

```python
from anthropic import AnthropicGoogleCloud

client = AnthropicGoogleCloud()
client.messages.create(...)
```

The `...` stands for the arguments the app already passes. Beta namespaces are reached the same way, for example `client.beta.sessions.*`. One caution applies: the platform has per-feature availability limits, so the developer should confirm that each feature the listing writer depends on is offered there.